**Receiving a Managed Agents session's events as a stream**

An application that wants the events of a Managed Agents session delivered over a streaming connection opens a server-sent event stream for that session. The client places the session's identifier, a string, in the `session_id` position of the URL path and sends a GET request:

```
GET /v1/sessions/{session_id}/events/stream
```

The messages that come back are typed as `BetaManagedAgentsStreamSessionEvents`. In the Claude API this operation is called Stream Events, and it belongs to the beta API.